**Q: Our team organizes everything in Zoho Projects with task lists, and I'm curious how much of that Claude can work with through the plugin. What's available?**

Task lists get six tools in the Zoho Projects plugin for Claude. These are MCP tools, the named operations through which the plugin lets Claude control Zoho Projects data. Three of them retrieve information: getTaskListsByPortal, getAllProjectTaskLists and getTaskListDetails. Two are for creation, createTaskList and createDefaultTasklist, and one, updateTaskList, makes changes. Note the spelling of createDefaultTasklist, which has a lowercase "l" in "list", unlike createTaskList and updateTaskList. The plugin's Claude marketplace listing shows no trash or restore tool for task lists. Only projects have those, in trashProject and restoreProject.